**Which PHP classes to import for a Claude tool that takes minutes**

Three lines of setup let a PHP agent start lengthy work for Claude and report back when it ends: a client that retries 10 times, a wait tool limited to 600 seconds per wait, and a running status on the first `tool_result`. This is the async tools feature of the Messages API, and named arguments carry the values in the PHP SDK.

```php
new Client(requestOptions: ['maxRetries' => 10])
WaitTool20261101::with(maxWaitSeconds: 600)
status: Status::RUNNING   // in ToolResultBlockParam::with(...)
```

The full names are `Anthropic\Messages\ToolResultBlockParam\Status` and `Anthropic\Messages\WaitTool20261101`.